Two browser tabs were open when an engineer at a solar installer copied settings for the link between Claude and the site-survey app, and one value may have come from the wrong tab. The install now fails with `Each tunnel has its own domain`.

For this setup error on an MCP tunnel in Claude Enterprise, compare both the tunnel ID and the tunnel domain with the tunnel's page in claude.ai, under **Organization settings > Tunnels**. On Helm the values are `tunnel.id` and `tunnel.domain`. On Docker Compose they are `TUNNEL_ID` and `TUNNEL_DOMAIN` in `.env`. Correct the wrong one and run setup again.

If both values match the page, the engineer's settings are not the problem. Setup stored a wrong value, and the fix is the procedure for correcting the wrong tunnel domain or ID.